A contractor building a warehouse-inventory agent on Claude Platform wants a colleague's help with a broken apply. They captured a debug log from the Anthropic Terraform provider (`anthropics/anthropic`) and are about to paste it into a busy chat channel:

```bash
TF_LOG_PROVIDER=DEBUG terraform apply 2> provider.log
```

The log is partly cleaned already. In logged API requests and responses, the provider redacts two things: its own credentials, and every field that the schema marks as sensitive.

Redaction doesn't guarantee a clean file. A secret can still appear elsewhere, such as in another field or in an error message. If the contractor once put a token into a field that isn't marked sensitive, it could show up in the log. They should read through `provider.log` and remove any secrets before sharing it.